# How to nominate yourself for Member in the MCP project

Member is the first rung above Contributor in SEP-2148, the Model Context Protocol's Contributor Ladder (a Process SEP created 2026-01-15, Final status). Members are established contributors who have shown ongoing commitment to MCP. You can reach the role by nominating yourself or by being nominated by a sponsor who has observed your work. The two routes are equally valid, and self-nomination is encouraged and preferred because it shows initiative and awareness of your own contribution scope.

**Collect your evidence.** Code is one recognized pathway to advancement. It covers SDK development (TypeScript, Python and others), testing infrastructure, and tooling and developer experience. Gather links to contributions that demonstrate you meet the requirements.

**Line up sponsors.** Nominating yourself does not remove the need for sponsorship. For Member, you need either 2 existing Members or higher who belong to different organizations, or 1 Core Maintainer or Lead Maintainer. Two Members from the same organization are not enough.

**Follow the four steps.**

1. **Nomination.** Open an issue using the nomination template, with your contribution links and sponsor confirmations. Sponsors confirm their support in that issue.
2. **Community review.** The community has 7 days to give input.
3. **Decision.** The approving authority reviews the nomination and decides.
4. **Onboarding.** As the new role-holder, you receive the appropriate access and onboarding.

A later move to Maintainer, the role with operational responsibility for a specific area, has a different approval rule. It takes 1 sponsor who is a Maintainer or Core Maintainer, and Core Maintainer approval on top of that.